# Meeting minutes: architecture review of a Managed Agents build assistant

**Agenda.** Three proposals concerning webhooks in a service that runs Claude Managed Agents sessions.

**Proposal 1: stop holding a stream open for each session.** The backend needs to know when a session becomes idle and currently keeps a server-sent events (SSE) connection alive to find out. The group noted that Anthropic can instead POST to our HTTPS endpoint whenever a Managed Agents resource changes state, which is an alternative to both SSE and polling. *Accepted.*

**Proposal 2: use the Managed Agents webhook feature to start a session on every GitHub push.** The proposer assumed that the feature could accept GitHub's request. It cannot play that role: Managed Agents webhooks travel from Anthropic to our server and carry news about session and vault state. They do not trigger sessions. *Rejected as written.*

The goal itself was kept. A GitHub push handler is ordinary application code: our service receives the push and calls `sessions.create()`. Anthropic specifies no wire format for that incoming request, so nothing about it depends on the Managed Agents webhook feature. *Accepted as amended.*

**Proposal 3: add a handler branch for credential failures and ship only the code change.** The endpoint is subscribed to `session.status_idled` alone. Subscriptions are made per `data.type`, the field that names the kind of event, and an endpoint receives only the types that it subscribes to. A branch for `vault_credential.refresh_failed` would therefore never run under the current subscription. *Accepted on condition* that the endpoint is also subscribed to that type.

**Actions.** Build the notification receiver, write a separate route for GitHub pushes, and subscribe to both event types.